**`toolset_name`: routing calls when the browser and computer toolsets share a request**

In the Claude Python and TypeScript SDKs, `toolset_name` marks which toolset a tool call belongs to. Its value is `browser` or `computer`. It matters when an application passes an instance of the browser toolset and an instance of the computer toolset (both classes are in beta) in the same request, as `tools=[browser, desktop]` in Python or `tools: [browser, desktop]` in TypeScript. The tool runner, the SDK helper that runs the agentic loop, reads the name on each call and hands that call to the instance it matches.